**Worked example: two apps, one App Attest integration**

A studio has a recipe app for iOS and a notes app for macOS. Both call the Claude API from the device using App Attest, which verifies each installation as a genuine build and issues it a short-lived token. The studio registered both in one app integration, the Claude Console entry that can list up to 32 bundle IDs.

The apps call Claude Opus 5.6, a Covered Model, meaning 30-day data retention is required. Anthropic keeps each request, earlier messages included, along with the response. The studio states this in its privacy policy and in the App Store privacy details.

A subscriber tier raises a different matter. The studio wants paying users to get longer conversations, but an App Attest token identifies the app and carries nothing about the person. The tier check therefore lives in the app's own logic.

Later the studio retires the notes app and considers revoking access. Revocation covers all bundle IDs in an integration and is permanent, so the recipe app would be stopped as well: its current tokens would be revoked and its devices could not get new ones.

The studio first creates a new integration for the recipe app and updates that app to use the new client ID. Then it opens `platform.claude.com/keys/app-integrations`, where the list spans every workspace in the organization, and narrows it with the **Workspace** filter. On the old integration's row it opens **More actions** (three dots), selects **Revoke**, and confirms. Any installation still using the old client ID loses access at that point.